**`postMessage()` and `onMessage` in the Zoom Layers API**

`zoomSdk.postMessage()` sends a message and an `onMessage` listener receives it, linking a Zoom app's sidebar instance to its separate camera or immersive instance. The partner-built Zoom plugin's Layers API reference, in Anthropic's knowledge-work-plugins repository, notes that `connect()` is not needed, because `postMessage` works between instances of the same app.

```javascript
// Sidebar instance → Camera instance (no connect() required)
zoomSdk.postMessage({ command: 'update-overlay', text: 'Q&A Time' });

// Camera instance listens
zoomSdk.addEventListener('onMessage', (eventInfo) => {
  if (eventInfo.command === 'update-overlay') {
    document.getElementById('overlay-text').textContent = eventInfo.text;
  }
});
```